**Where Anthropic explained training data and non-user privacy rights**

People who are not registered users of Anthropic's services may still have personal data incidentally processed as part of those services, and they may have privacy rights over it. Anthropic addressed this in a document released alongside the Privacy Policy update effective December 17, 2024, which also covered how its large language models are trained and how personal data from third-party sources may figure in that process. The document was the Notice on Model Training, which became the Non-User Privacy Policy in 2025.